Priya runs platform engineering at a mid-sized advisory firm. Her bankers want one automated flow that starts with comparable companies and finishes with a presentation in the firm's branding, and she wants it to run behind the firm's own systems.

The Pitch Agent managed-agent template covers that flow. It lives in Anthropic's GitHub repository anthropics/financial-services, in the directory `managed-agent-cookbooks/pitch-agent`. The template takes comps, precedents and an LBO (leveraged buyout) through to a branded pitch deck, end to end.

Priya also asks whether this differs from the plugin that analysts install. It is built from the same source as the `pitch-agent` Cowork plugin. The difference is the surface: this directory is the Managed Agent cookbook for `POST /v1/agents`, meant for a platform team that deploys the agent behind its own workflow engine.